`axScreenReader`, the Claude Code key for screen-reader mode (flat text with no decorative borders or animations), is honored in user settings, in managed settings, and in a file passed with the `--settings` flag. Claude Code ignores it in project settings (`.claude/settings.json`) and in local settings (`.claude/settings.local.json`). As a result, a repository has no way to enable or disable screen-reader mode, and your own local settings file doesn't either.